`new BetaFallbackState()` is created once per conversation when the Anthropic PHP SDK's `RefusalFallbackMiddleware` is in use. That middleware retries refused Claude `->beta->messages` calls on providers without server-side fallback support. The state object is passed as `requestOptions: ['fallbackState' => $state]`, and the same instance serves every turn of its conversation.

```php
use Anthropic\Lib\Middleware\BetaFallbackState;

$state = new BetaFallbackState(); // one for this conversation

$message = $client->beta->messages->create(
    model: 'claude-fable-5-2',
    maxTokens: 16000,
    messages: $history,
    requestOptions: ['fallbackState' => $state],
);
```

`MantleClient` and `Foundry\Client` need a hand-written retry instead.